**Q: A teammate insists we should begin near the top of the effort range on Claude Fable 5.2 and work downward until quality slips. Sensible plan?**

I'd begin at `high` instead. Effort is the setting that controls how much the model thinks, how many tool calls it makes, how long a turn takes, and how many tokens it uses. On the Claude API, Claude Fable 5.2 defaults to `high`, and that level already delivers most of the capability gain. The levels above it, `xhigh` and `max`, give uneven improvements that depend on the task, so the top of the range makes a poor baseline. Run your own evals at `high` first. Then test a step up or down, and keep the change only if your results support it.